**Q: Step by step, what happens to a report in Prosper Global's Claude test flow?**

In the test flow for CARM, Prosper Global's Community Accountability Reporting Mechanism, a report comes in, often in a local language. Direct identifiers and the most sensitive content are screened and redacted first. Claude then translates the report into clear English, tags it by theme, and proposes a severity grade against the team's six-level grading matrix, along with a short rationale. A CARM staff member reviews that output against the original and confirms or adjusts the grade. The work runs through the Claude Enterprise interface, with the grading guidance loaded as shared project knowledge. This was a testing setup at the time of the Claude for Nonprofits case study.